Noor splits her time between the platform team and the data team, and each team has a shared monthly allowance on the Claude apps gateway. When one allowance ran out, her requests kept working, and she asked her administrator whether the limit was broken.

It was working as designed. Each allowance is a pooled budget, a single monthly limit that a whole group spends against. For a developer in several groups with pooled budgets, the gateway counts each request against the first budget whose spend is below its limit. With one team's budget used up, Noor's requests counted against the other. A request is refused when every one of her budgets is used up.

Which budget comes first depends on `pooled_conflict_rule` in the `admin` block of `gateway.yaml`, which requires v2.1.319 or later. Its default, `default_order`, tries the largest limit first.